**Will my span and the Anthropic SDK's span show up side by side, or nested?**

*I'm sketching a trace view before writing any C#, and I assumed that they'd be siblings.*

They nest, three levels deep, when the SDK call runs inside your span. Your application's span contains the Anthropic C# SDK span, and the SDK span contains the Claude API span.

```csharp
using var tracerProvider = Sdk.CreateTracerProviderBuilder()
    .AddSource("com.anthropic.sdk.csharp*")
    .AddSource("MyService")
    .AddConsoleExporter()
    .Build();

AnthropicClient client = new();
var source = new ActivitySource("MyService");

using (source.StartActivity("summarize_issues"))
{
    var message = await client.Messages.Create(parameters);
}
```

In this example `summarize_issues` is the outermost span. Note the two `AddSource` calls on the OpenTelemetry tracer provider: `"MyService"`, the name of your `ActivitySource`, has to be added next to `com.anthropic.sdk.csharp*`, which matches the SDK's spans.